**Who can comment, who can reach Claude, and how to turn it off**

Being able to view a hosted page is enough to leave a comment on it. Getting that comment to Claude is tied to a different condition: anyone able to post in the Slack channel the page came from can do it. Once a team no longer wants comments on a page to reach Claude, the request goes in the Slack thread, telling Claude to stop watching that page. These rules govern pages published by Claude Tag.